Diego has connected his engineering firm's login system to Claude and keeps sending reminders asking everyone to use it. He wants it to be mandatory, both for office staff in Claude and for developers in Console.

Under centralized management, in beta on Enterprise plans, two settings in the parent organization console at admin.claude.com do this: Require SSO for Claude and Require SSO for Console. Turning them on forces single sign-on (SSO) for a domain's users. They apply per domain, so Diego sets them for each verified email domain he wants covered.

He can change them in either of two places. One is the Identity providers page, where he opens a configuration and uses its Domains section. The other is the Domains page. He needs a parent owner or admin role, because child organization admins can't see or change SSO enforcement.